**Q: Claude made the master service agreement (MSA) for my vendor in Cowork, but I forgot to ask for an NDA. Do I have to start over and re-enter everything?**

There's no need to. Send a follow-up prompt in the same Cowork session, and Claude can generate more documents from your templates using the same vendor details. That covers NDAs (non-disclosure agreements), SOWs (statements of work) and other vendor documents. Here is a prompt that names the template and says where the result should go:

```
Also generate an NDA from our template at ~/Documents/Templates/NDA-Template.docx and save it in the same folder as the MSA.
```

Swap in the path to your own template when you use it.